**Q: Why does Claude sometimes send an extra message before it uses one of my connected services? Seems like a bug.**

That's expected behavior in **On demand** mode, one of the three options in Claude's Tool access setting. In that mode, connectors (your connected services) aren't loaded in advance, so Claude searches for the right tool before using it. The search step adds one interaction, which is the extra message you're seeing. In return, it keeps the conversation from hitting length limits when you have many tools connected. Always available mode skips the search by loading all connectors at the start, but it uses more conversation space upfront.